`OTEL_ATTRIBUTE_VALUE_LENGTH_LIMIT` is the standard OpenTelemetry SDK limit on attribute value length. Claude Code v2.1.214 or later compares it with `CLAUDE_CODE_OTEL_CONTENT_MAX_LENGTH` and caps content-bearing telemetry attributes at whichever is smaller, which keeps the truncation marker within the SDK limit. The variants `OTEL_LOGRECORD_ATTRIBUTE_VALUE_LENGTH_LIMIT` and `OTEL_SPAN_ATTRIBUTE_VALUE_LENGTH_LIMIT` are read the same way, and the smallest value that is set applies to all signals.